Before a planning meeting, the operations lead at a healthcare company is asked whether any peers have people and AI agents working together as one team. He needs names, not a general impression.

Three names are Insight Health, Tennr, and Medallion. These healthcare organizations are building human-agent teams, meaning teams made up of both people and AI agents, with Claude Tag. Their work is the subject of "How healthcare organizations use Claude Tag," which appears under Healthcare & life sciences on the Claude Resources page. That gives the operations lead three organizations from his own industry to cite and one product they have in common. A separate entry on the same page describes how Anthropic itself deploys Claude Tag in Slack for ad-hoc data analytics questions.